A row in `matters/_log.yaml` marked `source: demand-letter` records a matter that began as a demand letter, in the litigation-legal plugin of Anthropic's claude-for-legal repository. Such a matter also has a `matters/[matter-slug]/matter.md` file that links back to the folder where the letter was drafted. The row and the link are created when the user says yes to the offer to create a matter, an offer that the plugin's `demand-draft` command makes after drafting the letter.